# Worked Example: Editing a Confluence Page Stored as ADF

Suppose page 67890 (a placeholder ID) needs a text change, made through the Confluence Cloud v2 API as documented by the confluence-api skill in Anthropic's claude-tag-plugins repository.

The edit begins with a read. `GET /api/v2/pages/{id}` fetches one page, and the query parameter `body-format` picks the form of the content:

```
GET /api/v2/pages/67890?body-format=atlas_doc_format
```

This endpoint also accepts `version`, a number that fetches a historical version, the boolean `get-draft`, and include flags such as `include-labels`, `include-properties`, `include-operations`, `include-likes` and `include-versions`.

With `atlas_doc_format`, the body value is a JSON string that contains an ADF document. It has to be parsed a second time before it can be edited:

```
jq '.body.atlas_doc_format.value | fromjson'
```

After the change, the document is turned back into a JSON-encoded string, because a write requires the value to be a string and not a nested object. The format is declared in `body.representation`. The other read-and-write option is `storage`, XHTML with `<ac:...>` macros; `wiki` markup is write-only and deprecated.

The update goes to `PUT /api/v2/pages/{id}`. If the page was at version 4 when it was read, the request sends 5:

```
PUT /api/v2/pages/67890
{"id":"67890","status":"current","title":"Release notes",
 "spaceId":"12345","parentId":"11111",
 "body":{"representation":"atlas_doc_format","value":"<JSON-encoded ADF string>"},
 "version":{"number":5,"message":"Fix wording"}}
```

The rule is that `version.number` equals the version read plus 1. A request that fails to increment it gets a `409` response.